**Does risk detection review the same 28 days every day?**

*My cost model for risk detection in self-hosted Claude Managed Agents assumes a rolling window: every daily run re-reviews the last 28 days of sessions. Is that how it works?*

No, that assumption needs changing. The 28-day window belongs to the first check. From then on, risk detection runs a daily check whose scope is the sessions that are new or have changed since the last check.

Model it as two parts: one initial check over the last 28 days of sessions, followed by daily checks sized by new and changed sessions. Count the changed ones as well as the new ones, since an existing session that changes is in scope for the next check. Each review calls Claude Haiku 5.5, billed by your server's inference provider.